The **KMS key ARN** field, used when adding a key for customer-managed encryption keys (CMEK) in the Claude Console on Claude Platform on AWS, identifies the AWS KMS key to register. Anthropic rejects two kinds of entry there: alias ARNs and multi-Region keys. Supply the key ARN of a single-Region key. A key labeled with an alias such as `anthropic-cmek` still has to be entered by its own key ARN.